# How many OAuth apps? A dialogue about connector sign-up with Claude

Two engineers at a recipe-planning service are adding sign-up from their connector, which relies on the beta feature for signing in with Claude.

**Mira:** I was going to create a fresh OAuth app in the Claude Console just for the connector. It keeps the website's setup untouched.

**Tomas:** It would also split our users. Each app assigns a person its own identifier, the `sub`. A cook who signs up on the website and later adds the connector would reach us under two different values, and we could end up creating two accounts. The product and the connector should share one app.

**Mira:** Which one? There's also an app for Linked billing.

**Tomas:** The website already supports signing in with Claude, so we open the app that it uses. Having a separate Linked billing app doesn't alter that choice.

**Mira:** And if the website had no Claude sign-in yet?

**Tomas:** Then we'd create an app, and it would be a confidential client.

**Mira:** So a second app is never appropriate?

**Tomas:** It is for the test server, the copy of our connector and authorization server that the listing doesn't use. That server gets a separate app with the same client type and the same setup, except that the redirect URI is the test server's. We hand the test server that app's client ID.

**Mira:** Do we have to publish it?

**Tomas:** No, the test app can stay unpublished.